The owner of a six-person landscaping company wants Claude's help writing a job ad and an offer letter for her first office hire. Before relying on it, she wants to know which mistakes the hiring workflow is written to avoid.

Those mistakes are listed in `gotchas.md`, a reference file of the job-post-builder skill. The skill is part of Anthropic's small-business plugin in the GitHub repository anthropics/knowledge-work-plugins, and the file sits at `small-business/skills/job-post-builder/reference/gotchas.md`. It names five pitfalls, each with a bad example, a good example and the reason it matters:

1. DocuSign login state
2. Missing candidate details before entering the browser
3. Re-asking for context the user already provided
4. Silently expanding the user's existing format
5. Inventing compensation figures

In Claude Code, she installs the plugin with:

```bash
claude plugin marketplace add anthropics/knowledge-work-plugins
claude plugin install small-business@knowledge-work-plugins
```